Noor supports the developers at a university lab, and one of them writes that "the key script broke again" with no further detail. She needs the actual error, and the lab also has unattended jobs with no screen to look at.

Claude Code records why an `apiKeyHelper` command, the one that fetches the API key, failed. In an interactive session, `/status` shows an `apiKeyHelper` row marked `Failing` with the last failure's detail, such as the exit code and the command's error output. The row disappears after the next successful run, so Noor asks for it before anyone retries. Before v2.1.274, `/status` showed only the credential source, not the failure.

For the unattended jobs in non-interactive mode, stderr also carries the specific reason. She can search the logs for the prefix `apiKeyHelper failed:`.